**Q: With the commerce-agents telecom demo, I assumed `--merchant` brings up the portal alongside the storefront. Is that how it works?**

A: No. In Anthropic's anthropics/commerce-agents repository, `--merchant` starts the API with the merchant portal, and the flag that runs both web apps over one API is `--all`. The three forms of the command for the telecom example (ACME Mobile) are:

```bash
python scripts/run_demo.py telecom               # API :8002 + storefront :3002
python scripts/run_demo.py telecom --merchant     # API :8002 + portal :3102
python scripts/run_demo.py telecom --all          # both web apps over one API
```

Without a flag you get the API on port 8002 and the shopper storefront on port 3002. With `--merchant`, the API stays on 8002 and the portal serves on port 3102.